Which conversations in Claude are kept out of training? Among them are the temporary ones that a user starts by clicking the ghost icon on a new chat outside of a project. These are incognito chats, and they aren't used for training. The feature is open to users on the Free, Pro, Max, Ultra, Team, and Enterprise plans, and the Privacy Center is the place to read more about it.